**Our team lead insists every Claude request with reasoning needs a hand-picked token allowance. We use the Anthropic PHP SDK with Claude Opus 5.6. Is she right?**

That advice fits models older than Claude 4.6. For Claude 4.6 and later (Fable and Mythos 5/5.1/5.2, Opus 4.6+, Sonnet 4.6+), the recommended extended thinking mode is adaptive thinking, in which Claude decides dynamically when to think and how much. You name the mode and supply no number:

```php
$message = $client->messages->create(
    model: 'claude-opus-5-6',
    maxTokens: 16000,
    thinking: ['type' => 'adaptive'],
    messages: [['role' => 'user', 'content' => 'Solve: 27 * 453']],
);
```

On Claude Opus 5.6 a thinking budget returns a 400. Thinking is always on for that model, so omitting `thinking:` is equivalent to the call above.